**Q: My signed upload URLs for a Claude connector have `x-amz-checksum-crc32=AAAAAA%3D%3D` in the query string. What is that, and should it be there?**

That value names the checksum of an empty body. It doesn't describe the file that Anthropic's servers will send to the URL, and it calls for a change in how you create your storage client.

When your MCP server signs upload URLs for the experimental File Uploads and Downloads extension (`io.modelcontextprotocol/files`), create your storage's JavaScript client with this option:

```javascript
requestChecksumCalculation: "WHEN_REQUIRED"
```

Then sign a new URL and check that its query no longer holds the value before you return it to Claude as an upload target.